Webflow, the website platform labeled an "Agentic Web Marketing Platform," is available to buy through the Claude Marketplace. An organization that has an existing Anthropic commitment can apply that commitment to the purchase. The Webflow listing has a "Request to buy" option and invites organizations to contact the team to find the right path for them.